Rewording a Claude prompt is premature when nobody has said what success looks like, when no empirical test checks results against that standard, or when no draft exists yet. Take a developer who keeps editing a ticket-sorting prompt and has no test for it. Anthropic's advice is to spend time putting the missing pieces in place before prompt engineering begins. Tips and guidance for that work appear in the guide titled "Define success criteria and build evaluations."